If a query returns a large table and only a total matters, having Claude read every row spends tokens for nothing. A script can do the summing or filtering and pass along just the finished answer. On the Claude API, that arrangement is programmatic tool calling: intermediate results flow to the Python that Claude runs in a code execution container, bypassing the context window, and the model sees the output after execution ends. The request must include the code execution tool, `code_execution_20260120` or newer.